The two Amazon Bedrock platforms differ on which models can think between tool calls in the Messages API. Amazon Bedrock (bedrock-runtime) lists Claude Sonnet 4.6, Sonnet 5.6, Opus 4.6, Opus 5.6 and Fable 5.2 as available, whereas plain Amazon Bedrock lists none of them. Those same five models are also available on Claude Platform on AWS, on Claude Models on Google Cloud (Anthropic managed) and on the Claude API. The capability in question is interleaved thinking, a part of adaptive thinking.